# Questions and Answers: Whose Credential Failed in Claude Code?

Claude Code's authentication errors involve several different identities. The wording shows which one is affected.

**My login will not refresh, and the message mentions another process. What happened?**
Two Claude Code processes collided over the refresh of your login. You will see either `Failed to refresh OAuth token: another Claude Code process is refreshing it or exited mid-refresh` or `Could not refresh your login because another Claude Code process is refreshing it`.

**What if the account itself is blocked?**
`Your account is on hold and can't sign in to Claude Code` and `Your account is on hold and can't use Claude Code` both send you to https://claude.ai/restricted. That page lets you view details or appeal.

**How do I recognize a problem with an MCP server's credential?**
An MCP server is an external tool server connected to Claude Code, and these messages name it. Examples are `A request to MCP server "<name>" was sent without your stored credentials`, `Couldn't read the stored credentials for MCP server "<name>", so the request didn't run` and `MCP server "<name>" requires re-authorization (token expired)`.

**Which messages point to a cloud provider?**
Rejected or stale credentials produce `AWS credentials expired or invalid`, `Google Cloud credentials expired or invalid`, `AWS authentication failed`, `Google Cloud authentication failed` or `Microsoft Foundry authentication failed`. Credentials that cannot be loaded produce `Could not load AWS credentials` or `Could not load Google Cloud credentials`. On Google Cloud's Agent Platform the text can be `Could not load the default credentials`.

**Do the messages change between surfaces?**
These errors apply across the CLI, the Desktop app and cloud sessions, because all three wrap the same Claude Code CLI.